`disableBundledSkills` is a managed config key that Claude Desktop v1.15962.0 (2026-06-25) added for third-party (3P) deployments. It turned off the skills and workflows that come bundled with Claude Code, with `deep-research` given as one example. The key took effect on the device that received the managed config, switching the bundled items off there.